From 20 MB to 32 MB is the range of request size limits that stayed in place on other platforms when Anthropic raised its own cap for the Messages API and the Token Counting API. Amazon Bedrock sits at the 20 MB end, and Microsoft Foundry sits at the 32 MB end. A request to either API that needs the new 128 MB allowance has to go through the native Claude API.